At $15 per month for a Premium seat and nothing for a Standard seat, verified research groups can pay a promotional rate for Claude over the 12 months that follow sign-up. Anthropic attaches conditions: availability is limited, only a limited number of groups are offered the rate, and it carries no guarantee. A group learns its final price once verification at sign up is done. These prices belong to the Claude Team plan for scientists.